**How does a paginated MCP tool tell the caller whether another page exists and where it starts?**

In the sample search tool from Anthropic's mcp-builder Node/TypeScript guide (v1 of `@modelcontextprotocol/sdk`), the output carries `total` (all matches), `count` (results in this response), `offset`, the list of users and `has_more`. A `next_offset` field is added only when more results remain:

```typescript
has_more: total > params.offset + users.length,
...(total > params.offset + users.length ? {
  next_offset: params.offset + users.length
} : {})
```

Suppose `total` is 45, `offset` is 0 and 20 users come back. Then `has_more` is true and `next_offset` is 20. On the last page `has_more` is false and `next_offset` is left out of the object.